**Q: Why does the NCR have a separate escape timestamp? Isn't the time we found the defect enough?**

They mark different moments. In Claude for Manufacturing, the `ncr-writeup` skill stamps `escape_detected_at` on the nonconformance report (NCR) when containment first places parts at or past a customer, and that is not the same moment as `found_at`. The stamp starts the escape-to-RFQ window of Chain 5 (supplier escape to alternate source), which runs from escape detected to supplier-caused determination to RFQ (request for quote) issued. It has to be recorded at the time, because it cannot be reconstructed afterwards. The `root-cause-capa` skill then carries `escape_detected_at` forward onto the supplier-caused flag.